Beyond its required inputs, the dcf-model skill in Anthropic's anthropics/financial-services repository accepts four optional parameters for a discounted cash flow (DCF) model. The projection period defaults to 5 years. Scenario cases give Bear, Base and Bull assumptions for growth and margins. The terminal growth rate defaults to 2.5-3.0%. A user can also supply specific inputs for WACC, the weighted average cost of capital, if not using CAPM, the capital asset pricing model.